Turns in a greenhouse-monitoring agent began failing after someone edited the settings of its self-hosted Claude Managed Agents server, which uses the `gateway` provider with `format: anthropic-messages`. The gateway's replies refuse the `thinking.block_binding` field. The edit had turned on `inference.thinking_binding`, which sends that field and the `thinking-binding-controls-2026-08-01` beta so that a model keeps its earlier reasoning.

When turns fail because a provider or gateway refuses the field or the beta, turn the setting off:

```yaml
inference:
  thinking_binding: false
```

Not every refusal fails a turn, since for some the server resends the call without the field and the beta. With the setting off, models that omit thinking text by default lose earlier reasoning with no error. Once the gateway forwards both the field and the beta, set it to `true`; with `gateway` the default is `false`.